**How the financial-services repository is laid out**

The GitHub repository anthropics/financial-services holds Claude Cowork plugins and Claude Managed Agent templates for financial services. Every named agent in it ships two ways from one source: once as a Cowork plugin and once as a Managed Agent template. The directory tree follows from that design.

Plugins live under `plugins/`, which divides into three parts. `agent-plugins/` holds the named agents, each as one self-contained plugin. `vertical-plugins/` holds the financial services industry (FSI) verticals, with their skill sources, commands and MCPs. `partner-built/` holds partner plugins from LSEG and S&P Global.

A named agent is identified by a slug, its directory name. Inside `plugins/agent-plugins/<slug>/` are the metadata file `.claude-plugin/plugin.json`, the file `agents/<slug>.md`, and a `skills/` folder. The markdown file is the canonical system prompt, and both wrappers use it. The skills are bundled copies synced from `vertical-plugins/`.

The Managed Agent wrapper sits in `managed-agent-cookbooks/`, which has one directory per named agent. Its `agent.yaml` points its system prompt and skills to `../../plugins/agent-plugins/<slug>/...`, which is how the template reuses the plugin's files. Next to it are `subagents/*.yaml`, which define depth-1 leaf workers, a `steering-examples.json` file, and a `README.md` that gives the security tier and handoff notes.

Two more directories complete the tree. `claude-for-msft-365-install/` is admin tooling for the Microsoft 365 add-in and is separate from the FSI plugins. `scripts/` includes `deploy-managed-agent.sh`, `check.py`, `validate.py`, `orchestrate.py` and `sync-agent-skills.py`.